A data analyst named Fen has a Claude Code plugin command that produces a summary, a table and a list of recommendations. Each part reruns the same costly analysis on an outside service, even though the numbers haven't moved.

Fen should cache the result, meaning keep it and reuse it. The tool-usage guide in the mcp-integration skill, one of seven skills in Anthropic's plugin-dev toolkit, lists caching among its performance optimizations for MCP (Model Context Protocol) tools. The command calls the expensive operation, stores the results in a variable, and uses them for subsequent operations. It re-fetches only if the data changes.

```markdown
Steps:
1. Call expensive MCP operation: mcp__plugin_api_server__analyze
2. Store results in variable for reuse
3. Use cached results for subsequent operations
4. Only re-fetch if data changes
```

All three parts of Fen's output then draw on one call.